Location filters are the search modifiers in the slack-search skill (part of the partner-built Slack plugin in anthropics/knowledge-work-plugins) that control where in Slack a query looks. The skill lists four:

- `in:channel-name` searches within a specific channel.
- `in:<#C123456>` searches in a channel given by its ID.
- `-in:channel-name` excludes a channel.
- `in:<@U123456>` searches in direct messages (DMs) with a user.

The IDs `C123456` and `U123456` are placeholder examples to be replaced with real ones.